**Sign-in codes and "Let Claude try" in Claude Desktop on 3P**

Claude Desktop on third-party (3P) places two limits on what Claude does while working with web pages through Claude in Chrome (Anthropic's browser extension) or the built-in browser. Finding sign-in codes works only after that capability has been turned on; until then, Claude can't look for them. The **Let Claude try** option for CAPTCHAs isn't available in Claude Desktop on 3P.